**Q: My team produces the same kinds of deliverables again and again in Claude Cowork. Is there something reusable that would improve the results?**

Skills are meant for this. Anthropic's Claude Cowork Product Guide describes skills as pre-written playbooks for common deliverables and team workflows, and says that they materially improve output quality. Its recommendation is to use skills early and often. For a team in your position, it adds a second suggestion: if the team has recurring workflows, consider building a custom skill for them. The quality claim is Anthropic's own, and the custom skill is offered as something to consider when a workflow recurs.